# Code review: parsing the Compliance API Delete project response in Python

A teammate wrote a Python helper that handles the JSON body returned by `DELETE /v1/compliance/apps/projects/{project_id}`, the endpoint in Anthropic's Compliance API that deletes a Claude project. On success the endpoint responds with HTTP 200 and a body shaped like this:

```json
{
  "id": "id",
  "claude_project_id": "claude_project_id",
  "type": "claude_project_deleted"
}
```

The submitted helper takes that body as a dictionary:

```python
def deleted_project(body):
    assert body["type"] == "claude_project_deleted"
    return body["id"]
```

**Comment 1: `id` is deprecated.** The replacement is `claude_project_id`, a string that names the Claude project that was deleted. The two fields always carry the same value, so switching changes nothing about what the helper returns today; it only stops the code from depending on a deprecated field.

**Comment 2: `type` is optional.** The comparison value is right, because `type` is a constant string confirming deletion and `"claude_project_deleted"` is the value it takes. Indexing with `body["type"]`, however, raises `KeyError` if the field is absent. Since `"claude_project_deleted"` is also the field's default, the helper can fall back to it.

The revised version addresses both comments:

```python
def deleted_project(body):
    kind = body.get("type", "claude_project_deleted")
    assert kind == "claude_project_deleted"
    return body["claude_project_id"]
```

Call this helper on the body of a 200 response, which is the case the shape above describes.